**Cleaning up Plugins through the Claude API**

A pipeline that finds a Plugin it did not create should not remove it for that reason alone, Anthropic's API reference cautions, since a member or an administrator might have added it in claude.ai. Removal is permanent and takes all of the Plugin's versions with it, matching an administrator's deletion in claude.ai. It reaches organization-owned Plugins and member-owned ones, even when the owner has left the organization.

```http
DELETE /v1/organizations/plugins/{plugin_id}
```

This beta endpoint of the Claude API is Delete Plugin.